**Q: My Claude agent seems to start from zero whenever I open a new session. Does Code w/ Claude 2026 have anything on that?**

Yes, the session to look for is "Agents that remember," a workshop at Code w/ Claude 2026. Its description opens with the problem you are describing: "Every time you close a session, your agent loses everything it learned." The workshop's answer is persistent memory, meaning memory that outlasts the end of a session so that what the agent learned is not discarded. Participants do the work themselves, since the description says that in the workshop "you'll wire persistent memory onto a Claude agent."